A Zoom Rivet app, in the architecture set out by the Zoom plugin's rivet-sdk skill, is a Node.js/TypeScript application. It handles OAuth install and token exchange with the app configuration held in the Zoom Marketplace, and it receives webhooks in this form:

```text
POST /zoom/events
```

Inside the app are Rivet's module clients. Each exposes a `webEventConsumer` for events and `endpoints.*`, the REST wrappers through which the app calls the Zoom APIs.